The founder of a small developer-tools startup has to choose an AI provider and wants to see how a bigger company made that comparison. Postman, the API platform, offers one account in Anthropic's case study. It evaluated multiple model providers by measuring output quality on development and coding tasks, and it found that Claude consistently delivered the best results, particularly for code generation. Postman went on to make Claude Opus 4.6 the default model choice in Agent Mode, its AI assistant.

A second finding concerned single-shot performance, meaning the quality of what comes back from one request. Postman's team found that Claude stood out here, because developers preferred a model that delivered complete, usable outputs over one that repeatedly asked for confirmation. CEO Abhinav Asthana said, "Claude consistently performs at the top for development tasks."